Claude Platform applies two different storage rules under Enterprise Frontier Safeguards (EFS), which is in beta. For Sealed Safety Data (prompts, responses, and model reasoning, encrypted in Anthropic's format), customer-owned storage is required. For Transcripts (readable copies of a prompt and response) and Safety Cases, it is optional. Customer-owned storage is a bucket in your own cloud account, used in place of Anthropic-managed storage.